# Troubleshooting: Setting Up a Custom Connector in Claude

Custom Connectors connect Claude (Desktop or browser) to remote Model Context Protocol (MCP) servers, which are MCP servers hosted on the internet. These entries cover points where setup can stall.

**I'm on the Connectors settings page but see no field for a URL.**
The URL field is in a dialog. Click the "Add" button in the top-right corner, choose "Add custom connector" from the dropdown, and the dialog appears. After typing the address, click "Add" to proceed with the connection.

**I'm not sure that I entered the right address.**
Get the URL from the developer or administrator of the server. It has to be complete: check that it begins with the protocol, `https://`, and that no necessary path components were cut off.

**Claude sent me to another company's sign-in page.**
This can be a normal part of setup. Most remote MCP servers require authentication, and the server's prompts may redirect you to a third-party authentication provider or show a form inside Claude. The method depends on the server, with OAuth, API keys and username/password pairs being common. Review the permissions being requested before you accept. Claude establishes its secure connection to the server once authentication is complete.

**The server is connected, but I can't find its resources or prompts.**
They are in the conversation's attachment menu. Click the "Add files, connectors, and more /" indicator at the bottom left of the message input area and hover over "Connectors". Then hover over the "Add to" entry for your server, such as "Add to Example Remote Server". The menu that opens shows the server's resources and prompts, and you select the items to include.